# Self-test with answers: building and testing Claude connector sign-up

These questions cover the beta feature that lets new users sign up with Claude while they add a developer's connector in Claude.

**1. An authorization request from Claude contains `idp_hint=claude`. What did the person choose, and what is the server asked to do?**
They chose **Continue with Claude** in Claude's dialog box. The parameter asks the developer's authorization server to skip its login form and sign them in with Claude. Choosing **Use a different login** sends the request without it.

**2. Which host tells the developer who the person is?**
The host is `auth.claude.com`. The developer sends its own sign-in request there, inside the request that Claude made, and the person approves it on Claude's approval page.

**3. Which role does the setup require?**
It requires the Admin role in a Claude Console organization.

**4. What must be true of the homepage?**
It must sit on a domain that the developer can prove it controls.

**5. What link between the Console and claude.ai do testing and review need?**
A Console Admin has to manage the connector's listing on claude.ai, using the same Claude account.

**6. What counts as a test server?**
It is a copy of both the connector and its authorization server, and the listing doesn't use it.

**7. Which client ID does the test server get?**
It gets the client ID of a separate OAuth app created for testing. That app matches the main app's client type, is set up the same way, and uses the test server's redirect URI.

**8. Must the test app be published first?**
No. It can remain unpublished.